Two backend developers share a desk. When Lena asks Claude Code for a proposal on her wide monitor, it shows up in a panel beside the conversation. Omar types the same command in a narrow split pane on his laptop and never gets the panel.

The panel is the plan sidebar. From Claude Code v2.1.346 onward, the `/plan` command can open Claude's plan in a sidebar, but only under two conditions: the session must start in fullscreen mode, and the terminal must be at least 110 columns wide.

Omar should confirm he runs v2.1.346 or later, widen his terminal to 110 columns or more, and start a session in fullscreen mode. One difference matters before he does: where `/plan` opens a sidebar, the session stays in its current permission mode, so Claude can make any edits that mode allows while planning.